**Q: I keep my Daytona API key and the environment key on my own host, so I take it nobody else in my workspace can run up my Daytona costs through the claude-quickstarts demo?**

They can. The README of the Daytona demo in anthropics/claude-quickstarts warns that anyone who can create a session in your workspace with this `environment_id`, the ID of the self-hosted environment, gets a sandbox on your Daytona bill. The host app, `daytona_webhook.py`, drains that environment's work queue and provides a Daytona sandbox for each session it claims.

In the README's words, "The environment is the unit of trust." The ability to create sessions against that environment is what decides who can spend on your Daytona account.